# Decision guide: shipping v3.1623 settings to a mixed Claude Desktop fleet

When some devices run Claude Desktop v3.1623.0 (2026-10-20) or later and others run older builds, decide on each managed setting separately.

**Add `icon` to `managedMcpServers` now?** Yes. Earlier releases ignored the value and kept the entry. On v3.1623.0, remote and local entries took a PNG or JPEG as a base64 `data:` URI of up to 4,096 characters, and any other non-blank value produced a configuration warning and was ignored.

**Add names such as `CronCreate` or `LSP` to `builtinToolPolicy`?** Only with older devices in mind. v3.1623.0 accepted all built-in tool names published by its Claude Code. An older build dropped each unfamiliar name with a configuration error, and if no name remained, it asked before each tool it knew.

**Set a release channel or shortcut?** Both keys first shipped in v3.1623.0: `releaseChannel` (enum, `stable` or `staggered`, under `autoUpdate` in JSON) and `quickEntryDefaultShortcut` (string, under `workspace`).

**Edit `sshHostAllowlist` (beta) before updating?** Yes, if sessions use jump hosts. v3.1623.0 required hosts from `ProxyJump`, or from a `ProxyCommand` written `ssh -W %h:%p host`, to be listed by `HostName`.

**Move on to v3.1623.4 (2026-10-22)?** It matters where `isLocalDevMcpEnabled` is `false` or `allowedPluginMcpServers` is in use. A local MCP server from Claude Code's `managed-mcp.json` ran there if `${VAR}` appeared only in `env` values, and it stayed stopped if a variable was in the command or arguments.

**Push a first device-management profile to running apps?** In v3.1623.0, `relaunchEnforcementHours` had no waiting period when a profile setting more than the app-behavior keys first applied to an app started without one, and the app would run on that profile after restarting.